**I've already set up a bunch of MCP servers in the Claude Desktop chat app. It's all Claude, so can the Claude Code CLI use them without my retyping everything?**

You don't have to retype them, but you do need to copy them over. The Claude Desktop chat app is a separate app from Claude Code, and it keeps its MCP (Model Context Protocol) servers in `claude_desktop_config.json`. Claude Code has a command that copies servers from that file into the CLI:

```bash
claude mcp add-from-claude-desktop
```

Run this command on macOS or WSL. Once it finishes, `claude mcp list` in your shell shows the servers and their connection status.